**Keeping remote session messages in the right order**

Two messages in a remote session transcript from the Compliance API can share a timestamp, or a later message can show an earlier one, when writes happened concurrently. That timestamp records the commit and is named `created_at`; sorting on it can scramble the conversation. Keep the sequence that Retrieve remote session messages delivers in its `data` array, which follows transcript position. Individual messages are identified by an `id` like `csev_abc123`.